Comparing two request dumps from a Java museum audio-guide writer, a developer sees that cache markers placed on turns two and three are gone from a re-upload of the whole chat, while the marker on the system prompt survived. It looks like a serialization bug.

It is intended behavior of the SDK thread helper for message threads (beta), here used with `claude-sonnet-5-5`. Whenever the helper sends earlier turns again, it leaves out their `cache_control` breakpoints. That happens in a replay, where the full conversation goes out in a new create request after an error such as `thread_not_found`, and in the first turn of a copy made with `thread.fork()`.

Four things go out exactly as the application gave them: the newest messages, `system`, `tools`, and the top-level `cache_control`. The developer needs no cleanup code for old breakpoints and can keep marking the newest message.